**What is the Legal plugin I keep seeing in the Claude marketplace? Who is it meant for?**

Legal is a plugin for in-house legal teams, listed in the Claude marketplace at claude.com/marketplace/plugins/legal. According to its listing, it speeds up three kinds of recurring work: contract review, NDA triage (sorting incoming non-disclosure agreements) and compliance workflows. The listing names three further jobs it helps with: drafting legal briefs, organizing precedent research and managing institutional knowledge. The same listing says that all outputs should be reviewed by licensed attorneys.